**SEP-2567: design influence and implementation surface**

SEP-2567 (created 2026-03-11) removes sessions from the Model Context Protocol (MCP) instead of defaulting them off, and besides list caching it gives two reasons. First, a primitive shapes server design: when the spec offers session-scoped state, server authors reach for it in workflows that explicit IDs would serve better. Second, fewer primitives mean a smaller implementation surface, since each protocol concept has to be implemented by SDK authors, documented, and learned by new users.